**After IT turned on a marketplace allowlist, the plugins I keep in `~/.claude/skills/` vanished from Claude Code, though my ordinary skills still work. What happened?**

Those are skills-directory plugins: folders under `~/.claude/skills/` or a project's `.claude/skills/` that contain a `.claude-plugin/plugin.json`. Any `strictKnownMarketplaces` allowlist stops them from loading unless it includes this entry, which matches no marketplace:

```json
{ "source": "skills-dir" }
```

Ask your administrator to add it to managed settings. One exception applies: if they lock any customization type with `strictPluginOnlyCustomization`, skills-directory plugins stay unloaded with or without the entry. Your ordinary skills survived because the allowlist doesn't apply to a plain skill, meaning a `SKILL.md` without that manifest.